**Q: Client still has to send `initialize` first, right? Targeting MCP 2026-07-28.**

No. Model Context Protocol (MCP) specification revision 2026-07-28 made the protocol stateless by removing the `initialize`/`notifications/initialized` handshake (SEP-2575). The protocol version and the client's capabilities now travel with every single request, inside its `_meta` field, under two keys:

- `io.modelcontextprotocol/protocolVersion` holds the protocol version.
- `io.modelcontextprotocol/clientCapabilities` holds the client capabilities.

Put both on each request rather than announcing them once at the start. When the versions don't match, the request returns `UnsupportedProtocolVersionError`. A client that wants to choose a version up front may call `server/discover`, which servers on this revision must implement, before sending anything else.